Finished research reports are piling up on Mei's server because she never knows when a client will come back for them. She runs a multi-agent research tool exposed over the Model Context Protocol (MCP).

MCP tasks address this. A task wraps a request and can be queried by its task ID. For deep research tools, SEP-1686, the Tasks proposal created 2025-10-20, supported polling a tool call's state deterministically, so that the result can be retrieved immediately and then deleted from the server.

One piece was left outside the proposal: telling the model that a result is ready. SEP-1686 treated that as a host application concern, so the application connected to Mei's server has to handle it. The proposal is preserved as a historical record of the experimental tasks feature in the `2025-11-25` specification, and the draft specification moves tasks into the `io.modelcontextprotocol/tasks` extension (SEP-2663).